# Threat model: how data can leave a self-hosted Claude Managed Agents sandbox

On Kubernetes, self-hosted Claude Managed Agents runs each session's shell and file tools in a sandbox pod. A prompt injection can steer the agent into sending data to any address that pod can reach. The main control is `egress.mode` in `cma-values.yaml`, which should be the narrowest mode in which the agents' commands still work.

**Path 1: the open internet.** Under `publicInternet`, a sandbox reaches your servers, the dispatcher (the component that assigns pods to sessions), a DNS server and the public internet. Anything that sandbox code can read, it can send out. Reserve this mode for commands that need the whole internet, run by agents that handle neither sensitive data nor untrusted content. Otherwise pick a narrower mode before installing.

**Path 2: the cluster itself.** A cluster's API endpoint usually has a public address, so list it under `egress.clusterCIDRs`, for example `203.0.113.10/32`. The chart blocks `10.0.0.0/8`, `172.16.0.0/12`, `192.168.0.0/16` and `100.64.0.0/10` without help; add any pod, service or node range that falls outside them.

**Path 3: allowed hosts.** Under `gateway`, a sandbox reaches your servers, the dispatcher and, through the egress gateway, the hosts you list. A listed host that accepts uploads, such as a Git host, can receive data, so include only what commands need. Omit `api.anthropic.com`: these sandboxes have no need for it, and code bringing its own Developer API key can send data out through it.

**Path 4: the server.** `egress.mode` governs only the sandbox's own traffic. Model calls and MCP server connections originate at your server and work in every mode, and an agent can still send data through them.